A newly added Claude Tag connector, such as Gong, reaches threads in two different ways. Threads started after it is added pick it up on their own, in channels where the connector is on. A thread that already existed does not work that way: there, ask Claude to use the service by name, for instance by telling @Claude to use Gong.